**I'd like a "frontend" team and a "backend" team in one Claude Code session, and ideally reuse one of them from another terminal. How do I set that up?**

Neither part is supported. With Claude Code's experimental agent teams, a session has exactly one team, and that team is scoped to that session. You can't create additional named teams, and you can't share a team across sessions. You can still split frontend and backend work within the single team by having different teammates own each layer. For separate sessions that you run yourself, cross-session messaging lets Claude pass findings between them without a team.